Months ago, Dana connected her office's room booking tools to Claude Code for her own use in every project. Now her coworkers want the same tools in the shared repository, and she is looking for a setting that switches the entry from personal to shared.

The tools come from an MCP server, a program that gives Claude tools, and the setting in question is its scope, which decides who can use the server and where it is saved. In Claude Code the scope is fixed once the server is added. Changing it means removing the server and adding it again with the new scope, from the repository's root folder:

```bash
claude mcp remove rooms --scope user
claude mcp add --scope project rooms -- \
  uvx --from "mcp[cli]==2.4.0" mcp run path/to/server.py
```

The first line deletes her personal entry. The second saves `rooms` in `.mcp.json`, which Dana then commits.